Advisors and async tools both break on a self-hosted Claude Managed Agents release older than 0.20.0, in different ways. The old release can't start sessions for an agent that has a session advisor, so remove the advisor from every such agent. Sessions that use async tools can have turns fail on the old release, so let each one finish and then archive it. Do both while 0.20.0 is running, before redeploying the old release.